**Where to send requests for Claude for Government audit events**

Pointing a collector at `api.anthropic.com` is the wrong choice for Claude for Government audit events. Take the domain name from the address of your organization admin portal instead, and append the fixed path `/gateway-api/v1/compliance/activities`. Check your network rules as well: any tenant restriction your network enforces covers these calls in the same way. The domain in the portal's address is the Claude for Government service hostname, and the Compliance API is served from it.